`client.beta.sessions.events.stream(session.id)` opens the event stream of a Claude Managed Agents (beta) session in the Python SDK. Events are the messages exchanged between an application and the agent. The stream is opened first in a `with` block, the user event is sent after that, and a `for` loop handles events as they arrive:

```python
with client.beta.sessions.events.stream(session.id) as stream:
    client.beta.sessions.events.send(
        session.id,
        events=[{"type": "user.message", "content": [{"type": "text", "text": "List the first 20 Fibonacci numbers"}]}],
    )
    for event in stream:
        if event.type == "session.status_idle":
            break
```